**Q: `publishNotReadyAddresses` on the Agent Proxy Service: set it or not?**

That depends on your replica count. When the pod for Claude Code's self-hosted Agent Proxy (public beta) uses `/readyz` as its readiness probe, set the Kubernetes Service's `publishNotReadyAddresses` field to `true` for one replica, and omit the field for several replicas.

The example deployment runs a single replica, so its Service includes the field:

```yaml
spec:
  type: ClusterIP
  publishNotReadyAddresses: true
  selector:
    app: agent-proxy
  ports:
    - port: 8443
```

If you start from that example and later scale the proxy to several replicas, remove the `publishNotReadyAddresses` line from the Service.